"cursor does not match current query parameters" is the message on a 400 error from the Claude Enterprise Spend Limits API. Cursors are bound to the filters that issued them. The error appears when a request passes an old cursor after `user_ids[]`, `period[]`, `status[]` or `actor_ids[]` has changed. Hold the query parameters constant throughout a pagination sequence, or begin a new sequence at the first page.